**`asGitHubRepository().id()` on listed session resources**

`asGitHubRepository()` reads an entry from a Claude Managed Agents session's resource list as a mounted GitHub repository, and `.id()` then gives that repository's resource ID. The list itself comes from `client.beta().sessions().resources().list(session.id())` in the beta API of the Anthropic Java SDK, with the entries available through `.data()`.

```java
var listed = client.beta().sessions().resources().list(session.id());
var repoResourceId = listed.data().get(0).asGitHubRepository().id();
```

Index `0` picks the first entry, which in this example is a GitHub repository.